**Worked example: reading cache counts across three turns**

Alex pastes a research paper into a chat app built on the Claude Messages API and asks about it over three turns. The app resends the whole conversation each time, so the paper travels with every request, along with all of Alex's messages and Claude's replies. The app uses automatic prompt caching, meaning a top-level `cache_control` field on each request, so that Claude needn't read the old text from the start and turns become faster and cheaper.

Each response has a `usage` field with three token counts. Example values are:

| Turn | `cache_read_input_tokens` (read) | `cache_creation_input_tokens` (written) | `input_tokens` (not cached) |
|---|---|---|---|
| 1 | 0 | 14,050 | 4 |
| 2 | 14,050 | 680 | 4 |
| 3 | 14,730 | 300 | 4 |

Adding across a row gives all the text sent in that request. Turn 2 sent 14,050 + 680 + 4 = 14,734 tokens, and turn 3 sent 14,730 + 300 + 4 = 15,034.

On turn 1 the read count is 0, so nothing came from the cache, and the API wrote 14,050 tokens. Turn 2 read those same 14,050 tokens and wrote only the 680 new ones. The read count for turn 3 equals 14,050 + 680, which is what the two earlier requests had written. This happens because automatic caching covers everything up to and including Alex's newest message, so each request reads the earlier turns and writes just the additions.

The table shows working caching in two ways. A read count above 0 marks turns 2 and 3 as cache reads, and that count grows every turn while the written count stays small.